`secret_store.approle` holds the AppRole login settings that a self-hosted Claude Managed Agents server uses with `secret_store.type: hashicorp_vault`. Two are required with this method. `secret_store.approle.role_id` (`CMA_SECRET_STORE__APPROLE__ROLE_ID`) is the ID of the AppRole role that the server logs in as. `secret_store.approle.secret_id_file` (`CMA_SECRET_STORE__APPROLE__SECRET_ID_FILE`) is the path of a file with the role's `secret_id`. `secret_store.approle.mount_path`, where Vault mounts the method, defaults to `approle`.